**Open Claude Console** is the label that the button on the Claude page in the Google Cloud console takes once your Anthropic organization for Claude Models on Google Cloud (Anthropic managed) is active. When you click it, Google Cloud first checks your IAM access. It then redirects your browser to `platform.claude.com`, where you are signed in to the new organization.